**Briefing: salary band work with the Ravio MCP**

*Subject.* The Ravio MCP connects Claude to Ravio's compensation data. This briefing covers the tools whose names concern salary bands (a company's pay ranges), scenarios and lookups.

*Stated purpose.* Modelling band scenarios is one of four tasks that Ravio's Claude marketplace listing gives as examples. The others are pricing a role, finding flight risks across a team and drafting an offer letter for a top candidate. Ravio says a single conversation with Claude can cover all of them.

*Building and checking bands.* Six tools deal with creating, extending and checking bands. Three of them create: `create_band_group`, `create_band_location` and `create_bands_from_market`. Two extend what exists: `add_job_titles_to_band_group` and `add_geographical_location_to_band_location`. The sixth, `get_band_issues`, is the checking tool.

*Scenarios and removal.* For scenarios the Ravio MCP has a matched pair, `create_scenario` and `delete_scenario`. Three further deletion tools apply to bands: `delete_band_group`, `delete_band_location` and `delete_bands`. Band groups and band locations therefore each have a create tool, an add tool and a delete tool.

*Lookups.* Two tools begin with `find_`. They are `find_benchmarking_locations` and `find_job_positions`, and their names point to benchmarking locations and job positions respectively.

*Point to note.* The tool set goes beyond reading data, since it includes tools named for creating, adding to and deleting band structures and scenarios.